**Briefing: periods, currencies and bases in tax-season-organizer**

A ledger figure depends on the dates it covers, the currency it is in and the accounting basis behind it. The Connector Query Guide for tax-season-organizer, a skill in Anthropic's small-business plugin, gives Claude a rule for each.

*Reporting period.* In quarterly mode with QuickBooks, the Profit & Loss report (P&L) runs from January 1 to the last day of the most recently completed quarter. The skill captures `Total Income`, `Total Expenses` and `Net Ordinary Income`. The last of these is income minus expenses and is the basis for the tax calculation. Multiple income or expense categories are summed into a single bottom-line net profit.

*Cash or accrual.* If the user's QuickBooks is on cash basis, the skill uses it. For accrual books, Claude is told to note that in the output, because the accountant should confirm which basis to use for estimated taxes.

*Currency.* On Xero, `get_organisation_info` returns Country, Currency and the base currency of the P&L. The skill reads it first whenever the business context lacks Country or Currency.

*Year end.* Xero's `get_organisation_financial_year` supplies the year end. A US organisation on a calendar year is the case the Xero quarterly path was built for. A non-calendar year end shifts the months that "YTD" (year to date) covers, so Claude is to resolve the dates once and state the estimate's basis.

*Payment year.* In year-end mode, which totals contractor payments for 1099s, the guide says the payment date decides the year. A bill dated in December and paid in January falls in the later year. For Xero, Claude takes the date from the bill's payments, or from `fully_paid_on_date` where the connector exposes it, pulls bills from both calendar years around the boundary, and sums per contact by payment year.